A boutique owner wants to look up rival shops' ads while chatting on claude.ai, but she has never opened a terminal and doesn't plan to.

She can add QuickDesign as a custom connector, a one-time setup. On claude.ai she clicks her profile at the bottom left, then Settings, then Connectors, and chooses "Add custom connector". In the URL field she pastes the address of QuickDesign's remote MCP server:

```
https://app.quickdesign.io/api/mcp
```

She leaves authentication on OAuth, which is the default, and clicks Add. A QuickDesign login and consent step follows. Once the connection is approved, tools whose names begin with `quickdesign_` are available in any new chat she starts, and the QuickDesign CLI never has to be installed on her computer. These steps come from the quickdesign skill's MCP reference.